**Deployment permissions on Claude Models on Google Cloud (Anthropic managed)**

The `deployments` resource has eight Google Cloud IAM permissions on Claude Models on Google Cloud (Anthropic managed): `deployments.create`, `deployments.get`, `deployments.list`, `deployments.update`, `deployments.archive`, `deployments.run`, `deployments.pause` and `deployments.unpause`. The last four each unlock an action route of the same name:

```
POST /v1/deployments/{deployment_id}/archive
POST /v1/deployments/{deployment_id}/run
POST /v1/deployments/{deployment_id}/pause
POST /v1/deployments/{deployment_id}/unpause
```

`roles/claude.user` and `roles/claude.admin` include the full set of eight. `roles/claude.viewer` gets `get` and `list` only.